The head of a small startup has watched every release end in a last-minute rush, and her first hires spend their days putting out operational fires. Anthropic's guide "The Founder's Playbook: Building an AI-Native Startup" describes how it sees AI changing both problems. On releases, it says launch readiness shrinks from a pre-launch scramble into a continuous workstream. On growth, it says that at scale the operational weight that used to push early hires into firefighting roles can increasingly be handed off to AI. The stated benefit is attention: with that load passed on, the team can spend its time on the judgment calls that, in the guide's words, "become your moat."